# Worked Example: Logging Time and Saving a Filter in Jira Cloud

Suppose an engineer spent three and a half hours on issue `PROJ-1` and wants the time recorded through the Jira Cloud REST API. The calls here come from the Jira API reference in the jira-api skill of Anthropic's claude-tag-plugins repository.

First, the engineer's access can be inspected with `GET /rest/api/3/mypermissions`. The comma-separated `permissions` parameter must be supplied, and `issueKey` or `projectKey` may be added. For several checks at once, `POST /rest/api/3/permissions/check` accepts a body like `{"projectPermissions":[{"permissions":["EDIT_ISSUES"],"issues":[10001]}]}`. A group's members can be listed with `GET /rest/api/3/group/member`, using `groupname` or `groupId`.

The time entry, called a worklog, is sent to `POST /rest/api/3/issue/PROJ-1/worklog`. Its comment uses Atlassian Document Format (ADF), a JSON tree:

```json
{"timeSpent":"3h 30m",
 "started":"2025-06-01T10:00:00.000+0000",
 "comment":{"type":"doc","version":1,"content":[
   {"type":"paragraph","content":[{"type":"text","text":"Plain text "}]}
 ]}}
```

The field `timeSpentSeconds` can be used in place of `timeSpent`. If the entry needs correcting, `GET`, `PUT` and `DELETE` on `/rest/api/3/issue/{keyOrId}/worklog/{id}` read, edit or remove it. A system that mirrors time entries can sync incrementally with `GET /rest/api/3/worklog/updated`, which returns the IDs of worklogs changed since a timestamp.

To keep a search for later, the engineer creates a saved filter with `POST /rest/api/3/filter`, passing `name`, `jql` (the query in JQL, Jira's search language), `description` and `favourite`. It can be found again with `GET /rest/api/3/filter/search`, and `GET /rest/api/3/filter/{id}` returns it along with its `jql`. Dashboards are listed by `GET /rest/api/3/dashboard`, whose `filter` parameter is `my` or `favourite`.